The Code with Claude San Francisco session "From Code to Orchestration: Building with Claude in Amazon Bedrock" stated its intended result in one line of its description: "You'll leave with a working, team-tuned agentic dev environment on Bedrock." The session was billed at 45 minutes. According to the description, attendees would set up Claude Code in Amazon Bedrock, teach it their team's conventions with CLAUDE.md, and turn everyday workflows into reusable agent skills during that time.